`"type": "custom"` marks an entry in an agent's `tools` list as a custom tool in Claude Managed Agents (beta, header `managed-agents-2026-04-01`). Three more keys complete the object: `name`, `description` and `input_schema`, an object schema with `properties` and `required`. Async tools accept this definition unchanged, with no added field. In Python:

```python
tools = [
    {
        "type": "custom",
        "name": "deploy",
        "description": "Deploy a Git branch to staging",
        "input_schema": {
            "type": "object",
            "properties": {
                "branch": {"type": "string", "description": "Branch name"},
            },
            "required": ["branch"],
        },
    },
]
```